Network, VPN and endpoint logs in a SIEM (security information and event management system, for instance Microsoft Sentinel, Splunk, Cribl or Datadog) can be tied to a Compliance API activity through `actor.ip_address`. Endpoint and device inventory, and the client app behind a request, connect through `actor.user_agent`. Identity provider records join on `actor.user_id`, with `actor.email_address` as the directory fallback when a stable ID is unavailable. For any log with timestamps, correlate time windows on `created_at`. The actor fields are not present for every kind of actor, so read the `actor.type` discriminator before joining.